Marketing at a meal-kit company renamed the product an hour after a developer told Anthropic which Google Cloud bucket to expect. The bucket name now carries the old brand, and the empty-looking response has the developer wondering whether the call even worked.

It did. With customer-owned storage in Enterprise Frontier Safeguards (beta), registering through the Admin API returns an External Storage, Anthropic's record of your bucket. A fresh one includes these fields, among others:

```json
{
  "type": "external_storage",
  "status": {
    "type": "pending_configuration"
  },
  "setup_template_version": null
}
```

Both `pending_configuration` and the null are what a new registration returns.

The bucket name is a field in `provider_config`, as is the region. To change such a field before any workspace uses the bucket, delete the External Storage and register the bucket again with the new value.